**Each Agent SDK stream event contains the full reply so far, right?**

*I overwrite my display with every event, and it only ever shows a fragment.*

That assumption is the bug. In the Claude Agent SDK, a stream event (Python `StreamEvent`, TypeScript `SDKPartialAssistantMessage`) wraps a raw Claude API event, not accumulated text. The SDK doesn't build up the reply in these events, so your code has to extract each text delta and append it. With `include_partial_messages=True` in `options`, a Python loop can do this:

```python
text = ""
async for message in query(prompt="List the files in my project", options=options):
    if isinstance(message, StreamEvent):
        event = message.event
        if event.get("type") == "content_block_delta":
            delta = event.get("delta", {})
            if delta.get("type") == "text_delta":
                text += delta.get("text", "")
```

Render `text` rather than the latest chunk.